Marisol runs internal tools at a logistics firm on Claude Enterprise. A colleague mentioned that admins could now put questions about company usage straight to Claude, and she wanted to know whether this had really been released, when, and for whom.

The feature is Smart Reports MCP. Anthropic's Claude changelog announced on Dec 17, 2026 that Smart Reports MCP was available in beta. It lets Claude Enterprise admins ask Claude in a chat how their organization uses Claude.

Two limits in the announcement matter for Marisol's planning. The release was labeled a beta, and it was offered to eligible Claude Enterprise organizations. Her firm's Enterprise account is the right account type, but the beta is open to her firm only if the organization is among the eligible ones.